**Q: My typing animation assumes every streamed event from Claude on Vertex AI is one word, but sometimes a whole phrase lands at once. Is that a bug?**

That is expected behavior, and the one-word assumption is what needs to change. When Claude streams a response, each text chunk can contain multiple words or even complete sentences, so you are not guaranteed exactly one word per event. The chunk size depends on how quickly Claude generates each portion of text. Write your display code to accept a chunk of any length and append it to the text already on screen. Logic that counts events as words will be wrong whenever a chunk holds more than one.